# Reading and Changing Google-Managed Project Data Controls: A Comparison

The Claude API's beta Organization API includes two endpoints for the data controls of a Google Cloud project that uses Claude on Google Cloud's Agent Platform. One reports a project's encryption keys and storage buckets, and the other edits the controls. Both use the same path, in which `{project_number}` stands for the Google Cloud project, so the HTTP method alone decides which operation runs.

```
GET  /v1/organizations/providers/google/projects/{project_number}/data_controls
POST /v1/organizations/providers/google/projects/{project_number}/data_controls
```

| | Reading | Changing |
|---|---|---|
| Endpoint name | Get Google-Managed Project Data Controls | Update Google-Managed Project Data Controls |
| HTTP method | GET | POST |
| Purpose | Returns the project's encryption keys and storage buckets | Turns a control on or off, or changes the key or bucket set for a region |
| Handling of regions | Gives each region's status | Leaves omitted regions as they are |

The GET endpoint answers the question of what is in place. Its response covers the encryption keys and storage buckets for Claude on the Agent Platform, and it includes a status for each region.

Changes go through the POST endpoint, which can switch a control on, switch it off, or set a different key or bucket for a region. An update affects only what the request includes. Any control or region that the caller leaves out keeps its existing setting.